**Q: We're about to sign in to Parallel through the Parallel Search plugin for Claude. My understanding is that calls get charged at Parallel's own API rates once any included usage runs out. Correct?**

Yes. For the Parallel Search plugin in the Claude marketplace, signed-in calls are billed at Parallel's API rates after any included usage. Web monitoring carries its own billing note: each scheduled monitor run is billed. Signing in is what unlocks Research, advanced image search and monitoring, so those features fall under signed-in billing. Without an account, Search, Fetch, Decisions and fast image search still work, subject to usage limits.